A company's own policy on classifying workers can be in tension with the legal test that research turns up. When such a house classification policy is recorded in the CLAUDE.md config of Anthropic's employment-legal plugin, Claude's instructions are to apply the policy first and to flag any tension with the researched test. The order applies only where a policy has been recorded in that file. It comes from the plugin's worker-classification skill, published in the claude-for-legal repository.